Chat and Cowork unified is the entry that Enterprise members see on their usage page for the new unified Claude experience, in which a conversation starts as a chat and moves into a Cowork cloud session when a task needs agentic work. The entry shows the member's own usage of that experience. It's visible to members who have usage-based seats.